**Three client-side checks for missing group spend in the Claude apps gateway**

An unset group, an older Claude Code build, or an untrusted repository folder can each keep a developer's cost out of their group's total in the Claude apps gateway. The group is set with the `attributionProject` key, the required version is v2.1.327 or later, and folder trust matters because a repository's `.claude/settings.json` takes effect only after the developer trusts that folder. Run through these checks when the developer's `spend.metered` events in the gateway's audit log contain neither `billing_group` nor `billing_group_ignored`.